Auditing which scenario drives a revenue forecast is much easier, by the account of Anthropic's dcf-model skill, when projection formulas carry no IF statements and instead reference one consolidation cell. A formula such as `=D29*(1+$E$10)` grows prior-year revenue in D29 by the rate in `$E$10`. That cell belongs to a consolidation column and contains an INDEX formula returning FY1 growth for whichever scenario (Bear, Base or Bull) is selected. This is the revenue projection pattern that the skill, a discounted cash flow model builder in the anthropics/financial-services GitHub repository, tells Claude to follow.